**tres-explorer-tx-to-ledger**

`tres-explorer-tx-to-ledger` is a skill in the TRES Finance Plugin for Claude Code that adds a blockchain explorer transaction to the TRES Finance ledger. One case for using it is when the user provides a blockchain explorer URL. The plugin's listing names Etherscan, Polygonscan, Arbiscan, Basescan, Snowtrace and BscScan as examples of such explorers, and the list is not exhaustive.